A .docx file, the Word document format, is essentially a ZIP archive containing XML files and other resources, as the docx skill in Anthropic's guide "How to create Skills" describes it. The skill lists these key structures:

- `word/document.xml` holds the main document contents.
- `word/comments.xml` holds comments referenced in document.xml.
- `word/media/` holds embedded images and media files.

Tracked changes are marked with XML tags: `<w:ins>` for insertions and `<w:del>` for deletions.